A manufacturing systems analyst is auditing the overnight report and asks what Claude is told to check before it builds the page, talks about timing, or trusts a cleaned-up key match. The morning-plant-pulse skill in the Claude for Manufacturing plugin (a reference implementation, not actively maintained) assigns a file to each moment. Before building the page, Claude is to load `reference/compute-engine.md`, which describes what `pulse_model.json` holds and how each part is labelled. Before claiming anything about the trigger, it is to read `../../shared/scheduling.md`; the plugin does not schedule itself, and the skill forbids telling a user the report has been scheduled. When a match rests on a normalization nobody has approved, it is to read `../../shared/approval-gates.md`.